`BetaResumptionParam` is a union type in the Claude API's beta Messages reference, which documents `POST /v1/messages`. It has exactly two members: a value is either a `BetaResumptionEnabled` or a `BetaResumptionDisabled`. The two names correspond to resumption being enabled and resumption being disabled.

```
BetaResumptionParam = BetaResumptionEnabled or BetaResumptionDisabled
```